# Enterprise Admin Console users who see the gateway reason

With an Enterprise Admin Console sign-in, the provider decides how to respond when Claude Code's experimental Code Mode (JavaScript-driven tool calls) reports `it isn't offered yet through a gateway or proxy`. A provider excluded by the requirements, for example `Amazon Bedrock (Mantle)` or `Microsoft Foundry`, leaves one action: switch Code Mode off so the notice goes away. Any other provider means following the standard gateway steps, such as removing the gateway's settings and key when you don't need it. To see which case applies, run `/status` and read `API provider`.